**No second service to deploy**

A deployment checklist for a ferry-timetable assistant has an open line: "install web dashboard, pick a hostname." The developer has the company's self-hosted Claude Managed Agents server running and wonders whether platform.claude.com could serve as the dashboard instead.

The line can be deleted. A self-hosted Claude Managed Agents server serves its own console, a webpage for working with agents and sessions, at the same address as its API, and it does so by default. People can sign in once an administrator has done the one-time sign-in setup.

This console is not the Claude Console at platform.claude.com, despite the shared word in the name. The console on the server shows only what is on that server, so it is the place to look at the ferry assistant's agents and sessions.